**At which points in a Zoom Windows SDK app do I have to be pumping Windows messages?**

The Zoom plugin's Windows message loop guide names three stages: the wait after requesting authentication, the wait after joining a meeting until its status becomes in-meeting, and the main application loop, where processing must be continuous. In the guide's snippets, `ProcessMessages()` stands for the code that processes Windows messages:

```cpp
authService->SDKAuth(authContext);
while (!authenticated) {
    ProcessMessages();
}

meetingService->Join(joinParam);
while (meetingStatus != IN_MEETING) {
    ProcessMessages();
}

while (!exit) {
    ProcessMessages();
}
```

The guide adds that any other wait for an SDK callback needs message processing too.